The outer `tool_result` block, the wrapper that returns a tool's output to Claude, cannot be altered in either the C# or the Go tool runner (both beta) of the Claude API SDKs. C# constructs the block internally with no hook, so adding `cache_control` for prompt caching before the append is not currently supported. Go offers a workaround: a handler can set `cache_control` on the inner content blocks it returns, as in this return statement.

```go
return anthropic.BetaToolResultBlockParamContentUnion{
	OfText: &anthropic.BetaTextBlockParam{
		Text:         fmt.Sprintf("Matches for: %s", input.Query),
		CacheControl: anthropic.NewBetaCacheControlEphemeralParam(),
	},
}, nil
```